**If turn six goes out without the advisor in `tools`, what happens to the advisor results left over from turns one to five?**

The leftover blocks are fine. With the Claude API advisor tool (beta), through which the request's model consults a second model, old `advisor_tool_result` blocks in the history cause no error after the tool is removed, provided that you keep sending the `advisor-tool-2026-03-01` beta header so they are accepted. The model just cannot call the advisor on that turn.

The removal itself can still fail with a 400 in two cases. One is a pending advisor call (after `pause_turn`, or `tool_use` in the same turn). The other is that editing `tools` invalidates thinking blocks already in the history, which is rejected where the history-editing check is enforced unless `thinking.block_binding.prefix_mismatch_behavior` is `"drop_block"` (beta `thinking-binding-controls-2026-08-01`).